**The gap between a dead token and a finished rollout**

Manual rotation for a Helm-deployed Claude Platform MCP tunnel (research preview) opens a window of risk. The old token stops being valid at once, and any pod brought back up by an OOM, an eviction or a node drain with that token is unable to reconnect. The window closes when the cluster holds the new token and the rollout has finished, which the commands below accomplish. It opens with **Rotate token**, the button on the tunnel's detail page in the Console, used when the chart has no programmatic access.

```bash
kubectl -n mcp-tunnel create secret generic mcp-tunnel-token \
  --from-literal=tunnel-token='eyJ...' --dry-run=client -o yaml | kubectl apply -f -
kubectl -n mcp-tunnel rollout restart deploy/mcp-tunnel
```